**First time running a collector. The Claude API export said "Connection failure" in the morning and "TLS failure" after I changed things. Am I getting closer? And what would "Timeout" mean?**

Each error that the Claude API reports for OpenTelemetry deliveries has its own likely cause. "Connection failure" means that the API couldn't connect to your endpoint. "TLS failure" means a TLS problem, for example with the endpoint's certificate, so check that next.

"Timeout" means that the endpoint didn't respond in time. Per request, it has 5 seconds to finish the TLS handshake and 5 seconds to send response headers, and a delivery ends after 10 seconds in total.

The endpoint must accept HTTPS on port 443, whereas an OpenTelemetry Collector's OTLP/HTTP receiver listens on 4318 by default.